**Q: Does posting an event to a session in Anthropic's beta API start its sandbox? I'm wondering about interrupts in particular.**

Send Events tries to start the session's sandbox if none is running, with one exception: a request that holds only `user.interrupt` events does not try.

```
POST /anthropic/v1/sessions/{session_id}/events
```

In a session that has an `s3_mount` or `s3_object` resource, the request does not wait for the sandbox, and it still succeeds if the sandbox does not start. Messages that the session accepted are kept in that case, so do not send them again. A session with no S3 resource and no S3 skills folder differs, since the request there can wait for the sandbox and fail if it does not start.